The `skills/` directory of the GitHub repository anthropics/claude-code-playground holds reusable skills that the Anthropic DevRel team uses itself and that are not part of the official plugin marketplace. The repository is a playground of Claude Code setups, skills and demos, and it is not an official Anthropic product. Its entries, including these skills, are provided as-is, with no support and no guarantee that they still work. The DevRel team maintains the repository but warns that examples may break as Claude Code, the Claude API and the models change.